**Seeing the PagerDuty rotation that is really in effect**

A PagerDuty schedule's raw rotation configuration is not the same view as the result after overrides are applied. The result after overrides is in the `final_schedule` field, while the raw config sits in `schedule_layers[]` and the response also carries `overrides_subschedule`. To limit the rendered entries to a period of interest, pass ISO-8601 `since` and `until` values, optionally with `time_zone`. All three fields come back from a single call, which Anthropic's claude-tag-plugins repository documents in its pagerduty-api skill:

```
GET /schedules/{id}
```